**Q: Why would a legal tracking tool worry about spreadsheet formulas? What does the corporate-legal integration-management skill regard as risky text?**

The integration-management skill in Anthropic's corporate-legal plugin treats counterparty-sourced text as attacker-controlled. Its examples are contract quotes, party names, registered agent data and CLM exports. The risk is formula injection: a cell starting with `=`, `+`, `-`, `@` or certain whitespace characters, such as a tab or line break, will be interpreted as a formula or will break the row structure. For that reason, the skill requires Claude to neutralize formula injection before writing any cell in Excel, Sheets or CSV output.